**Can two user messages be sent back to back to Claude on Bedrock?**

*Q: I figured message order was only a style convention, so my app sometimes appends two user messages in a row before calling Claude on Amazon Bedrock. Is that fine?*

No. Alternation is a requirement of the Amazon Bedrock API for Claude, not a matter of style. Roles in the message list must follow the pattern user → assistant → user → assistant, where assistant marks Claude's replies. Never place two user messages next to each other, and never place two assistant messages next to each other.

A valid list reads like a natural conversation: user "What's 1 + 1?", assistant "1 + 1 is 2.", user "And 3 more?", assistant "3 + 2 is 5". Appending Claude's answer as an assistant message before adding the next user question keeps the order correct.